**What does "bad actor" mean in Claude for Manufacturing?**

In the breakdown-diagnosis skill of the Claude for Manufacturing plugin, a "bad actor" is the asset causing the most downtime. The skill's batch mode produces a ranked list of these assets.

According to the skill, maintenance managers use that list to decide where to spend. It names four kinds of spending: a rebuild, a replacement, an overhaul of PM (preventive maintenance), or a spare part that nobody currently stocks.